In staging, a trivia-night question generator sends short one-off prompts to `claude-sonnet-5-5`. When one is refused, the retry code looks for the token that makes a second attempt cheaper, finds `null`, and throws an exception. The developer suspects a broken setup.

The token is part of fallback credit, a Claude Platform beta (`fallback-credit-2026-07-01`) that credits a retry on a fallback model for the part the first model read from its cache. The most common cause of a `null` token is a request that read nothing from the cache, so check that first, although other conditions also decide whether a refusal has a token.

The code should treat `null` as an ordinary case and send the retry with no token. A field that is missing altogether is a different symptom: it calls for sending the beta on the first request.